Each environment key in self-hosted Claude Managed Agents is tied to one environment. It authenticates two things: the work queue of that environment and the sessions of that environment. Its holders are the workers that poll the server, meaning the programs that take work from the server and run an agent's shell and file tools in your sandboxes. A worker is either an `ant beta:worker` command or an SDK worker. The admin CLI, `cma-server-admin`, creates environments together with their environment keys.